An open-source maintainer commits a `.claude/settings.json` that protects two variables from Claude Code's sandboxed commands. One entry uses `deny`, which removes the variable. The other uses `mask`, which should show a placeholder while the sandbox proxy substitutes the real value on outbound requests. Contributors report that the second entry has no effect.

The cause is scope. `sandbox.credentials` can go in any settings file: user, project, local, or managed. Some of its parts are narrower. Claude Code honors `mask` entries, `allowPlaintextInject`, `awsPairs`, and `sigv4` only from user settings, managed settings, and the `--settings` flag. The `preset` key, which controls the credential locations hidden by default, has its own scope of user or managed settings.

The maintainer can leave the `deny` entry in the project file. Contributors who want the mask put it in `~/.claude/settings.json` or pass it with `--settings`.